**Out-of-range numbers can reach your browser executor**

A request to press a key 150 times, scroll 25 notches or read the tree at depth 0 would not be blocked by the Claude API, since bounds in the browser use tool are described to Claude rather than enforced. Validation therefore belongs in the application code that runs the calls. For `browser_toolset_20260801`, check that key presses repeat 1 to 100 times (`repeat`, default 1), scrolls cover 1 to 10 notches (`scroll_amount`, default 3), pauses and holds last 0 to 30 seconds (`duration` on `wait` and `hold_key`), and tree reads go at least one level deep (`depth`, default 15).